**Approving a LetsFG booking**

LetsFG, a flight and hotel plugin for Claude, completes a booking through e-mail approval. The user presses Approve in one e-mail from LetsFG. A LetsFG booking agent then buys the ticket or the room in the user's name and sends the confirmation. LetsFG's marketplace listing states that nothing is booked without that Approve click.